**Comparison: orchestrator with sub-agents versus Anthropic's advisor strategy**

Both designs combine a larger and a smaller model. Anthropic describes its advisor strategy, in which Sonnet or Haiku executes a task and Opus advises, as an inversion of the common sub-agent pattern.

| | Common sub-agent pattern | Advisor strategy |
|---|---|---|
| Model in charge | A larger orchestrator | A smaller, more cost-effective executor |
| How work moves | The orchestrator decomposes and delegates to smaller workers | The executor drives and escalates |
| Structure | Orchestrator plus worker models | No decomposition, worker pool or orchestration logic |

In the advisor design, frontier-level reasoning is used only when the executor needs it, so the remainder of the run stays at executor-level cost.

The advisor tool on the Claude Platform implements the handoff on the server side. Sonnet and Haiku know to invoke the tool when they need guidance, and the timing is the executor's decision. Anthropic routes the curated context to the advisor model and returns the plan inside the same `/v1/messages` request, with no extra round-trips or context management.

Billing follows the roles: advisor tokens are charged at the advisor model's rates and executor tokens at the executor model's rates. The advisor writes only a short plan, typically 400-700 text tokens, which is Anthropic's explanation for why total cost stays well below running the advisor model end-to-end.

One measured result comes from Anthropic's SWE-bench Multilingual evaluation reported on April 9, 2026. Sonnet 4.6 advised by Opus 4.6 (suggested coding system prompt, thinking off) beat solo Sonnet 4.6 (adaptive thinking) by 2.7 percentage points while cutting cost per agentic task by 11.9%. Both ran at high effort with bash and file editing tools, averaged over five trials of 300 problems in nine languages.